**Test inputs do not have to be typed out manually**

A developer who needs inputs for testing a Claude API prompt can ask Claude to produce them automatically. Writing every input by hand is the other valid route. Either approach ends with the same artifact, the evaluation dataset that supplies inputs to the prompt under test. In Claude Academy's "Building with the Claude API" course, that dataset is an array of JSON objects describing tasks, whichever way it gets created.